Six skills divide up organic traffic work in one Claude marketplace plugin. Setup falls to `organic-traffic-get-started`, reporting across sources to `organic-traffic-insights`, and SEO tool and webmaster data to `seo-tools`. Individual Google products are covered by `google-search-console`, `google-analytics-4` and `google-business-profile`. The plugin that includes all six, working through Windsor.ai, is Windsor.ai for Organic Traffic.